The log says `certificate renewal completed successfully`, yet several pods at a hotel booking company remain stuck while starting, and Claude still can't reach the room inventory service. Nobody knows why the certificate lapsed in the first place.

Two steps remain after a manual renewal of a Claude Enterprise MCP tunnel's server certificate.

First, the new certificate has to be put in use. On Helm, which this company runs, the engineer deletes each pod that is still in `Init`, so it restarts. On Docker Compose, the step is to copy the new certificate to any added hosts.

Second, whatever stopped the daily renewal needs correcting. On Helm, that means reading the logs of the renewal CronJob's failed Jobs and checking the `cert-renew` rule in the egress policy. On Docker Compose, it means checking the renewal schedule. These steps cover certificates that the setup component issues.